**Step 2 of programmatic tool calling: the model writes a script**

In step 2 of programmatic tool calling, the model writes a single script against typed functions that the Model Context Protocol (MCP) host generated, here `logging_getLogs`, `ticketing_createIssue` and the `LogEntry` type. This TypeScript files a ticket for each unique error from the past hour. Direct tool calling would send thousands of log entries through the model's context.

```typescript
const logs = await logging_getLogs({
  level: "error",
  since: Date.now() - 3600000,
});

const uniqueErrors = new Map<string, LogEntry>();
for (const log of logs.entries) {
  if (!uniqueErrors.has(log.message)) {
    uniqueErrors.set(log.message, log);
  }
}

for (const [message, log] of uniqueErrors) {
  await ticketing_createIssue({
    title: `Error: ${message}`,
    body: `First seen: ${log.timestamp}\nOccurrences: ${
      logs.entries.filter((l) => l.message === message).length
    }`,
    priority: "high",
  });
}

console.log(
  `Filed ${uniqueErrors.size} tickets from ${logs.entries.length} error logs`,
);
```